`anthropic_quickstart` and `anthropic_cookbook` are the two `metadata` keys in the frontmatter of the webhook-demo agent file in anthropics/claude-quickstarts:

```yaml
metadata:
  anthropic_quickstart: self-hosted-sandboxes/webhook-demo
  anthropic_cookbook: claude-quickstarts/self-hosted-sandboxes
```

The first key, `anthropic_quickstart`, names the example within the quickstart. The second, `anthropic_cookbook`, tells Anthropic which quickstart the agent came from. Comments in `agents/webhook-demo.md` mark both keys as safe to remove, unlike the `tools` entry in the same frontmatter, which is marked as required.